**Q: I'm new to this and a bit cautious. If Claude can write to our business systems through CData Connect AI, does the product say anything about controlling access or keeping a record of what happens?**

It does. CData Connect AI is a managed MCP (Model Context Protocol) platform that connects Claude to 350+ enterprise data sources, and its Claude marketplace listing addresses this in one sentence: "Ensure trusted boundaries with enterprise security, granular permissions, and complete audit trails." Granular permissions are the item that concerns access control, and complete audit trails are the item that concerns record keeping. Enterprise security is named alongside them. These three are the listing's own description of the platform, and the listing names them without going into how each is configured.